Connector approvals can affect a Claude scheduled task partway through a run. A connector gives Claude access to a tool your team uses, such as a ledger. When one of its tools requires your approval while the task is running, two outcomes are possible: the run may wait until you answer, or it may complete without using that tool. Scheduled tasks have their own approval mode, so check it after creating one.